A backend developer has started writing his own functions so that Claude can run shell commands, search a codebase and change files. He also wants the job to run overnight with nobody present to approve each step.

Claude Managed Agents already supplies these tools. Its built-in toolset, `agent_toolset_20260401`, contains eight: bash, read, write, edit, glob, grep, web_fetch and web_search. The toolset's `permission_policy` setting governs confirmation, and the value `always_allow` lets the agent run the tools without round-tripping to his code for approval.

In the Anthropic Python SDK, he builds this list and passes it as the `tools` argument of `client.beta.agents.create`:

```python
tools = [
    {
        "type": "agent_toolset_20260401",
        "default_config": {
            "enabled": True,
            "permission_policy": {"type": "always_allow"},
        },
    }
]
```

The policy is an object with a `type` key, and it sits inside `default_config` next to `enabled`.